**Does `lapsed` only hit accepted risks?**

*I read `lapsed` as "an accepted risk expired because an admin altered a setting." Is that what the Compliance API Activity Feed means by it?*

That reading is too narrow. On an `org_security_control_attestation_updated` activity, `lapsed` means that the check result or the control's current value differs from the one the attestation was saved against. An admin need not have done anything: the current value can change with no setting changed, for example when Anthropic rewords it.

The `status` field holds the value that ended, and it can be any of `completed`, `accepted_risk` or `control_failed`. The activity can also come later than the change that caused it, so its position in your Security posture timeline may trail the cause. Attestations of manual controls never get one.